Priya runs IT for a logistics company on Claude Enterprise. She keeps a spreadsheet of the add-on bundles that teams have built for Claude, and it is always out of date, because staff also publish bundles in their own personal collections without telling her.

The List Plugins endpoint of the Claude API replaces the spreadsheet. A request to `GET /v1/organizations/plugins` lists the Plugins created under the organization, with the newest ones first. The list draws on two places: the organization's own plugin marketplaces and the personal plugin marketplaces of its members. Priya sees company-owned and member-owned Plugins through one endpoint, and recent additions appear at the top.

The endpoint belongs to the Plugins API, which serves Claude Enterprise organizations only. Claude Platform (Claude Console) organizations and organizations with HIPAA readiness enabled cannot use it.